`ListComplianceActivities` is the IAM action on Claude Platform on AWS that authorizes `GET /v1/compliance/activities`. That route reads the Activity Feed of the Compliance API. The Activity Feed is an audit log that spans the whole organization, and access transparency events are among its contents. Holding the action is not enough on its own: the route responds with an error until the organization has set up the Compliance API.